# Code review: an MCP client's metadata document

**Change under review:** a public Model Context Protocol (MCP) client adopts a Client ID Metadata Document, the JSON file whose HTTPS URL doubles as the OAuth `client_id`. The review applies SEP-991 (created 2025-07-07), which is Final and historical; the current specification is authoritative. The file will be served at `https://app.example.com/oauth/client-metadata.json`.

```json
{
  "client_id": "https://app.example.com",
  "redirect_uris": ["http://localhost:3000/callback"],
  "token_endpoint_auth_method": "none"
}
```

**Blocking: `client_id`.** The value fails two rules. It has no path component, which the URL MUST contain alongside the "https" scheme, and it differs from the address where the file is hosted, which it has to match exactly.

**Blocking: `client_name` is missing.** This human-readable name appears in authorization prompts and is one of four required fields, together with `client_id`, `redirect_uris` and `token_endpoint_auth_method`.

**Accepted: `token_endpoint_auth_method`.** "none" is the value for public clients. A client can instead use `private_key_jwt`, because the metadata is able to provide public key information.

**Comment: `redirect_uris`.** The array form is correct. Serving the file over HTTPS cryptographically ties these URIs to the client's identity, so a server can trust that an attacker did not supply them. That blocks the redirect manipulation seen with self-asserted registration. The only entry here is a localhost address, though, and a metadata document cannot by itself stop localhost URL impersonation.

Corrected version, which remains valid JSON as required:

```json
{
  "client_id": "https://app.example.com/oauth/client-metadata.json",
  "client_name": "Example MCP Client",
  "redirect_uris": ["http://localhost:3000/callback"],
  "token_endpoint_auth_method": "none"
}
```